The tests for accepting grants are the checks that a Keycloak administrator runs on a realm before it goes into use. They apply when Keycloak, an open-source identity and access management server, acts as the authorization server for workload authorization grants, the grants that a self-hosted Claude Managed Agents deployment signs. The full run includes the tests that belong to the deployment's operator as well as the administrator's own.